Writing guidance for Claude in one Slack channel doesn't cancel what the workspace already tells it: both sets apply, with the channel's text added on. Other workspace values reach only the channels that lack their own, so this Claude Tag setting, `instructions`, is the exception. To drop the channel's addition and keep just the inherited guidance, send `None` from the Python SDK:

```python
client = anthropic.Anthropic()

client.beta.organization.claude_tag.slack_channels.update(
    "slch_011CZkZmRt4vNq8sHbYw2KdX",
    settings={"instructions": None},
)
```

The channel that this call returns has no instructions in it. The Claude Tag API is in beta and limited to Claude Enterprise organizations.